**Keeping many Skills available without filling the context window**

A large set of Skills does not have to crowd Claude's context window, Anthropic says, because Skill content loads in stages rather than all at once. What gets read first is only the metadata: each Skill's description and summary. Full instructions come in once a Skill matches the task, and any executable code or reference files wait until they are actually required. In Anthropic's words, Claude "accesses exactly what it needs, when it needs it." The March 5, 2026 guide "Skills explained" calls this design progressive disclosure.